# A Letter to a New Teammate About Parsing Claude's Routing Output

Welcome aboard. Your first task touches the Python code that turns a Claude Messages API response into a ticket category. We copied its structure from Anthropic's ticket routing example, where the prompt tells Claude to put a one-sentence summary in `<summary>` tags and the category, called the intent, in `<intent>` tags. The variable `message` below is the result of `client.messages.create()`.

```python
if message.stop_reason == "refusal":
    raise RuntimeError("Claude declined to classify this ticket.")
summary_and_intent = next(
    (block.text for block in message.content if block.type == "text"), ""
)
intent_match = re.search(r"<intent>(.*?)</intent>", summary_and_intent, re.DOTALL)
intent = intent_match.group(1).strip() if intent_match else ""
```

Please keep the refusal test on top. If Claude declines a ticket, the response has no complete text, so nothing useful remains to parse and the deployed function should stop there.

You may wonder about the generator expression. It walks the content blocks, ignores any whose type is not `text`, and takes the first one that is. The final `""` argument is the fallback when no such block exists.

The last two lines capture whatever sits between the intent tags and trim its whitespace. If the tags are absent, `intent` becomes an empty string and no exception is raised. The summary is extracted by an identical pair of lines that search for `<summary>` tags, with the same empty fallback.

One more thing you will notice: we don't stream. These regular expressions run over the complete response at once, so the deployed call sets `stream=False`. The evaluation copy of the function omits the `stream` argument altogether and is also non-streaming.